**Q: I'm only a 1L, so the bar is a long way off. A classmate said `/law-student:study-plan` handles finals and ordinary semester studying too. Is she right?**

She is. The first thing the `study-plan` skill in Anthropic's claude-for-legal Law Student plugin asks is which of three things the plan is for. For the bar exam, it reads the bar date from your practice profile (the details saved about you) and confirms it, or asks if no date was captured. For a specific law school exam or set of finals, it asks which class, what date and what format. For a general semester study cadence, meaning outlining, reading and drilling across all classes, it asks for the term-end date and uses that as the anchor.